**Q: I'm pulling raw video out of meetings with Zoom's Linux Meeting SDK and would like to pick the video size myself. What are my choices, and where do I set it?**

Call `setRawDataResolution` on your video helper object and pass one of the `ZoomSDKResolution` values. The Meeting SDK Linux reference in the partner-built Zoom plugin (anthropics/knowledge-work-plugins) shows five of them, covering 90p, 180p, 360p, 720p and 1080p:

```cpp
videoHelper->setRawDataResolution(ZoomSDKResolution_90P);
videoHelper->setRawDataResolution(ZoomSDKResolution_180P);
videoHelper->setRawDataResolution(ZoomSDKResolution_360P);
videoHelper->setRawDataResolution(ZoomSDKResolution_720P);
videoHelper->setRawDataResolution(ZoomSDKResolution_1080P);
```

Those lines list the alternatives, so use the one with the resolution you want. The method belongs to the `IZoomSDKRenderer` interface and returns an `SDKError`.